A practice administrator is covering for a colleague on leave. She needs to know which clients have something due soonest, which staff member looks after each one, and who can open their records.

If her firm uses Dext, the bookkeeping automation platform, the portfolio features of the Dext connector for Claude cover all three needs. They list and filter clients by five criteria: accounting integration, product, managed status, health score or next deadline. They also show who manages what and who has access. She can ask Claude for clients filtered by next deadline, and then ask who manages the ones at the top. The answers are grounded in live Dext data. Because access follows her existing Dext permissions, the list includes only the practices and clients she can already see in the Dext app.